**What a Zoom code-for-token request carries**

Turning an authorization code into tokens takes four params in the In-Client OAuth example of the partner-built Zoom plugin in Anthropic's `knowledge-work-plugins` repository: `grant_type: 'authorization_code'`, the `code`, a `redirect_uri` read from `ZOOM_APP_REDIRECT_URI`, and the `code_verifier` saved in the session for PKCE. The app's credentials travel in a Basic header built like this:

```javascript
'Authorization': 'Basic ' + Buffer.from(
  `${process.env.ZOOM_APP_CLIENT_ID}:${process.env.ZOOM_APP_CLIENT_SECRET}`
).toString('base64')
```

The backend sends all of it by POST to `https://zoom.us/oauth/token`.